Avoid designing an integration that depends on every one of the session agent's tools reaching the agents that a workflow creates. In Claude Managed Agents (beta), a workflow is a program the agent writes to run many agents, and an agent defined by that program does get all of the session agent's tools, MCP servers and skills, without an API guarantee that it will. The defined relationship is a subset of what the session agent (the agent the session runs) has, with permission policies on tools unchanged. These workflow-defined agents are called inline agents.